**Q: What happens if I give /math-proof:siege a setting name it doesn't know, say ROUNDS=5?**

It's an error. The siege skill of the math-proof plugin for Claude Code accepts eight names: DIR plus the seven settings ESC_ROUND, WAVE, WAVE_DEEP, MAX_ROUNDS, MIN_ROUNDS, REFINE_STEPS and MAX_COMMIT. Any other leading token whose name is a word of two or more capitals and underscores and whose value is a whole number is rejected. The skill tells Claude to say that the name is not a setting, list the accepted names, and note that if the token is really part of the problem, the problem can be given as a file path instead. Claude then stops before creating anything.